**Incident review: delayed retries lost their fallback credit**

**Background.** A summarization service calls `claude-opus-5-6` on the Claude API and retries refusals on another model. It uses fallback credit, a beta feature in which a refusal carries a credit token, and a retry that redeems the token pays the fallback model's cache read price for tokens that the refused request read from its cache. The service sends best-effort retries, which succeed at the normal price when the token fails.

**What happened.** A backlog held retries in a job queue for about twenty minutes. Credit tokens expire after 5 minutes, so the late retries paid the cache write price. Users still received answers, and nothing alerted the team, because a best-effort retry with a failed token still succeeds.

**A second gap.** One worker attached the beta header `fallback-credit-2026-07-01` only to retries. Its refusals had no token, since a token is issued only when the refused request itself had the beta.

**Recovery.** The extra spend could not be reclaimed. A retry that has been served at the normal price is never credited later. A few retries that the API rejected during the same period cost nothing, because rejected retries aren't billed.

**Actions.**

- Move retries out of the shared queue so that they are sent within 5 minutes of the refusal.
- Add the beta header to every request that might be refused.
- Log `usage.fallback_credit.status.reason` on best-effort retries, which gives the cause when a token fails.